A threat analyst worries that an AI investigator without a fixed checklist will wander off and miss the standard checks. She asks whether anyone has seen what happens when the model is simply handed tools and an objective.

Jackie Bow, who leads Anthropic's Detection Platform Engineering team, described that experience with CLUE (Claude Looks Up Evidence), Anthropic's internal detection and response platform, whose reported results were generated using Claude Sonnet and Opus models. She said: "When we gave Claude latitude to explore—access to tools and a goal, rather than a rigid sequence—it often took investigation paths we wouldn't have prescribed. Sometimes those paths surfaced context we'd have missed." Her claim has two parts: the unexpected paths happened often, and they turned up missed context sometimes.